**Q: Does the Claude Cookbook moderation pipeline recompile the policy for every item? That sounds expensive at our volume.**

It doesn't. The Python notebook "Content policy enforcement with Claude" has two Claude stages that run at different frequencies. Compilation, which turns the written policy into JSON rules, runs once per policy change. Extraction, which pulls typed fields out of a submission, is the single Claude call made per piece of content. The rule engine that produces the verdict makes no model call at all:

```python
f = extract_fields(s["submission"], dom["schema"], doc.get("derived_fields", {}))  # Claude call
v = evaluate(doc["rules"], f, s["context"])  # no model
```

At volume, that leaves exactly one prompt to optimize: the extraction prompt.